# Test plan for a Sign in with Claude handler

This plan covers a back end that receives the redirect from `auth.claude.com`, redeems the one-time code and validates the result. Sign in with Claude is a Beta Service, so behavior can change. `state` and `nonce` are random values that the back end stores with the browser session when sign-in starts.

**Callback cases**

| Input | Expected result |
|---|---|
| Approval: valid `code`, `iss`, `state` | Continue to the code exchange |
| Decline: `error=access_denied`, `error_description`, valid `iss` and `state`, no `code` | Stop at the `error` check |
| `state` absent or wrong | Stop and redirect to an error page |
| `iss` absent or wrong | Stop and redirect to an error page |
| Wrong `state` together with `error` | Fail on `state`, because the order is `state`, `iss`, `error` |

After a `state` or `iss` failure, assert that the final URL holds no code.

**Token response fixture**

```json
{
  "access_token": "EXAMPLE_ACCESS_TOKEN",
  "token_type": "Bearer",
  "expires_in": 3600,
  "id_token": "EXAMPLE_ID_TOKEN",
  "scope": "openid email"
}
```

Confirm that the handler identifies the user from `id_token` and uses none of its claims before validation. Signing in has no need for `access_token`.

**ID token cases**

Each of these tokens must be rejected:

- `iss` differs from `https://identity.anthropic.com/users`.
- `aud` differs from your client ID.
- `exp` has passed.
- `nonce` differs from the stored value.

Most JWT libraries cover the signature and `exp`. The `iss` and `aud` cases catch a common gap, since many libraries check those claims only when given expected values. The `nonce` comparison is your own code.